Before a budget meeting, the lead developer of a film-subtitle polishing service is asked whether retries on backup Claude models are receiving the credit meant for them. He has been trying to guess from monthly totals.

His service uses client-side fallback, the beta SDK middleware that resends a refused request to fallback models he lists. The check he needs is available per response. To confirm that the fallback credit applied on a retry, he reads this field:

```
usage.fallback_credit
```

One condition matters: the field is read on a non-streaming response. If the service normally streams its output, he should run the check on a request sent without streaming. To be sure that he is looking at a request that was retried, he can also read the response's `model` field and its `fallback` blocks, which show which models ran.